**Which Redis commands the Python Agent SDK's example store runs**

An `RPUSH` and an index update grouped in one `MULTI` is how the Claude Agent SDK for Python's example Redis store writes transcript entries; that operation is its `append()` method. Reading a transcript back takes `LRANGE 0 -1` over the list, and that is its `load()` method. Both belong to `RedisSessionStore`, the reference Redis implementation of the `SessionStore` protocol, which developers copy from the SDK repository's `examples/` directory into their own projects.